A team running a Claude Opus model finds that its evals still fall short even at higher effort, which is the point at which moving to Claude Fable 5.2 makes sense. Another organization, verified for Mythos access, wants to go from Claude Mythos 5.1 to Claude Mythos 5.2. Neither is starting from Claude Fable 5.1, and both have a documented path: step-by-step instructions for all three origins are in the migration guide for Claude Fable 5.2 and Claude Mythos 5.2.